The owner of a candle shop, who has no legal training, receives a letter about her label design and has Claude analyze it. She thinks of writing "privileged" across the top and emailing the analysis to her business partner and her supplier.

For a user who is a non-lawyer and not a registered patent agent, the `/ip-legal:cease-desist` skill in Anthropic's claude-for-legal ip-legal plugin marks the triage memo "CONFIDENTIAL — NOT PRIVILEGED." The block says the document is not privileged unless and until a licensed attorney reviews it. It tells her to treat the memo as confidential, not to forward it to anyone outside the legal review chain, and to bring it to counsel so counsel can mark it. It warns that forwarding it as "privileged" before an attorney reviews it does not make it so and can harm her if the matter becomes contested.